**The stop button that leaves background work going**

A legal-tech developer adds a Stop button to a contract review tool. Clicking it silences the agent, yet the background review of hundreds of contracts never reports an ending.

The tool uses dynamic workflows in Claude Managed Agents (beta, header `managed-agents-2026-04-01`). A workflow is a program that the agent writes to run many agents, and a workflow run is one execution of it on the server. The button sends a `user.interrupt` event with no `session_thread_id`. Sent that way, or with the primary thread's ID, the interrupt stops the agent's own turn and ends no run.

Afterward the session's runs might pause or keep running, and their events might not show which. The button's label should therefore promise only that the agent's turn stops. Ending the runs takes a `user.message` that asks the agent to stop them.